Suppose the legacy oracle, meaning the reference that says how the old code behaves, or a fixture a test depends on, is absent while a modernized module is being checked. Skipping the comparison would let the suite look green without proving anything, so the comparison test is required to go red instead. An unreachable oracle is treated as something for Claude to repair, and calling the suite passed in that state is ruled out. This fail-never-skip requirement comes from Step 3 of `modernize-transform`, a command of the code-modernization plugin for Claude Code.